`--fork-session` prevents lost messages when one Claude Code session is resumed twice at once. Without it, two terminals or two `claude -p` (non-interactive) runs that resume the same session at the same time both write to a single transcript. When you resume that session later, messages from one of them can be missing. Add the flag to each `claude` command to keep both conversations:

```bash
claude --resume <session-id> --fork-session
```